A business student is unsure how to phrase a request for help with company accounts, and whether a small one-number question is even suitable.

The SKILL.md of the analyzing-financial-statements skill in Anthropic's claude-cookbooks repository gives three example requests of different sizes. A broad one works from attached documents: "Calculate key financial ratios for this company based on the attached financial statements". A narrow one puts the figures in the sentence and asks for a single price-to-earnings ratio: "What's the P/E ratio if the stock price is $50 and annual earnings are $2.50 per share?" A third targets one area and one statement: "Analyze the liquidity position using the balance sheet data". The student's quick question follows the second pattern, with a price and annual earnings per share typed directly into the request.